Claude 4.6 models had medium thinking effort recommended as their computer use default in Anthropic's May 13, 2026 article "Best practices for computer and browser use with Claude," because it offered the best accuracy-to-cost ratio. The article recommended low for high-throughput or cost-sensitive workloads and high for complex one-shot tasks. It noted that if a system supports retries, medium may achieve the same eventual success rate as high.